Nobody at a mapping software company runs `helm upgrade` by hand; Argo CD syncs everything. So when an engineer reaches the point of issuing a server certificate from a replacement certificate authority (CA) that the company supplies for its Claude Enterprise MCP tunnel, the `--set setup.force=true` flag has nowhere to go.

Argo CD has its own way to run setup. The earlier Helm instructions still apply: in each cluster, create a Secret with a new name from `ca.crt` and `ca.key`, record the old name in `certificates.caSecret`, and point that value at the new Secret. Then set `setup.skip: false`, run one full sync, and change `setup.skip` back to `true`. This step puts the new certificate in service, and `helm rollback` doesn't undo it.